A small agency lets Claude patch the live scripts behind client websites. After one bad edit, the developer discovers there is no earlier copy. His quick fix is a `backups/` folder placed inside the same project tree that Claude works in.

Claude makes these edits through the text editor tool (`str_replace_based_edit_tool`), a client-side Claude API tool whose commands the application carries out on its own filesystem. The application should include a backup system that copies each file before Claude is allowed to edit it, especially important or production code. The `undo_edit` command was removed in `text_editor_20250429` and is also absent from `text_editor_20250728`, so those versions offer no undo command to fall back on.

The folder's location needs changing too. The backup directory should sit outside the directories Claude can edit, so the copies stay beyond the reach of the same editing commands.